Suppose a script has to pull cost reports and also check each member's spend limit in Claude Enterprise. Those tasks belong to different APIs, yet the script doesn't need two keys. Scopes from several APIs can be combined on one Enterprise Admin API key, so selecting both `read:analytics` and `read:spend_limits` gives a single key access to the reports and to the limits.